The Schwab Advisor Services connector for Claude is, by Schwab's disclosures, not an AI model, and it does not itself generate advice, recommendations or responses. Schwab calls it "a connection layer that enables authorized users to retrieve authorized Schwab data for transmission to approved third-party tools and AI services." Its role, as disclosed, is retrieving authorized data so that it can be passed to those approved tools and services.